A merchandiser at an apparel shop uses a back-office assistant. The pricing tests pass and the inventory tests pass, but when she asks about a discount and supply in one sentence, the assistant deals with one and drops the other.

Anthropic's guide to the anatomy of effective commerce agents (September 2026) uses a matching example: an operator asks, "if I mark this down 15%, do I have enough stock to cover the demand?" That is a pricing question and an inventory question together. The right answer stages the markdown, meaning it proposes the change for approval, with a stock projection attached. Wrong answers do one and skip the other.

Evals written per capability won't catch this, because each grades only its own half. The guide advises writing cases for requests that need two neighboring capabilities together and grading both halves of the answer.